**When exact-match scoring fails good answers**

A QA engineer named Tomasz scores his team's documentation assistant by comparing strings, and correct answers keep failing because they are phrased differently from his answer key. A judge model that grades on substance solves this, as the Claude Cookbook's Retrieval Augmented Generation guide (July 2, 2024) demonstrates in its end-to-end evaluation.

In the recorded run, Claude 3.5 Sonnet served as the judge. It passed answers whose wording, formatting or level of detail differed from the reference, provided no critical information was missing or contradicted. A numbered list was accepted where the reference used prose. Critical factual errors failed: one answer claimed that Claude 3.5 Sonnet and tool use both became generally available on June 20, 2024, while the reference gave May 30, 2024 for tool use. The judge returned `<is_correct>false</is_correct>` for merging the two dates.